After a reorganization at a board game publisher, a central infrastructure group took over issuing server certificates. One holdout is the running deployment that links Claude to the playtest feedback tracker, which was installed with a setup token and still handles its certificates itself. A developer is hunting for the setting that flips it over.

For MCP tunnels in Claude Enterprise, the certificate option of a running install is changed with a second install, which replaces the first.

The publisher's target is the your own server certificate option. The group creates the certificate authority (CA), an Owner (Owner or Primary Owner) adds it in claude.ai, and the group issues the server certificate for the tunnel stack's proxy. From then on, the CA key is in the publisher's own certificate system, and the group checks and renews the server certificate.